**Why a 25x multiple needs peer figures**

A price-to-earnings ratio of 25x sits above a peer group trading at 20x and below one trading at 35x, so the number says nothing until the reader knows where competitors stand. That reasoning is why valuation in a single-company earnings preview is presented in comparison with peer companies. The argument and the instruction to Claude both come from earnings-preview-single, a skill that ships in the partner-built S&P Global plugin in the anthropics/financial-services GitHub repository.